Incomplete background does not stop a contract review in Anthropic's Legal Productivity Plugin: Claude is told to go ahead with whatever the user supplies and to note the assumptions it makes. The background it requests up front has four parts, namely the user's side (vendor/supplier, customer/buyer, licensor, licensee, partner or other), the deadline, any focus areas, and deal context covering things like size, strategic importance or an existing relationship. The deadline matters because it affects the prioritization of issues. These questions form the "Gather Context" step of the review-contract skill.